Claude Opus 5.5 is available on five platforms: the Claude API, Amazon Bedrock, Claude Platform on AWS, Google Cloud, and Microsoft Foundry. Amazon Bedrock and Claude Platform on AWS are listed by Anthropic as two separate entries. One requirement is tied to particular platforms: on the Claude API and Google Cloud, computer use with Opus 5.5 needs the `computer_toolset_20260801` toolset.